At a five-person startup, Wanjiru holds a key tied to one workspace and wonders whether it can rewrite the network addresses that the whole Claude Console organization accepts.

The call she needs is Replace IP Allowlist in the Claude API, `POST /v1/organizations/ip_allowlist`, and a workspace-scoped personal key is not among its accepted credentials. In a Claude Console organization, the endpoint accepts any of these:

- an Admin API key
- an OAuth access token with the `org:admin` scope
- a personal key or service account key that isn't scoped to a workspace and whose linked account has the admin role

For the third option both conditions must hold. Claude Enterprise organizations instead use an organization-level Admin API key with the `write:ip_allowlist` scope. The IP Allowlist API is in beta, and every request needs the header `anthropic-beta: admin-ip-allowlist-2026-10-22`.